A DevOps engineer wants Claude Code to work unattended in a Linux container whose default user is root. She launches it with approvals off and gets this message:

```text
--dangerously-skip-permissions cannot be used with root/sudo privileges for security reasons
```

On Linux and macOS, the message means that `bypassPermissions` mode, which disables most permission prompts and safety checks, was started or allowed as root or under `sudo`. The remedy is to start Claude Code again as a non-root user.

Since her goal is to run autonomously in a container, the dev container configuration is the better route, because it runs Claude Code as a non-root user. The mode should only be used in isolated environments like containers, VMs, or dev containers without internet access, where Claude Code cannot damage the host system.